**Q: How would a co-browsing agent know that a customer's entry failed validation?**

The Form Completion Assistant use case, from the partner-built Zoom plugin in Anthropic's knowledge-work-plugins repository, marks the field with a CSS class when the customer leaves it. It attaches one `"blur"` listener to the form in capture mode, which is what the third argument `true` selects:

```javascript
form.addEventListener("blur", (e) => {
  if (e.target.validity.valid) {
    e.target.classList.add("valid");
  } else {
    e.target.classList.add("invalid");
  }
}, true);
```

The listener reads `e.target.validity.valid` and adds either `valid` or `invalid` to the field. The use case calls this real-time validation assistance: the support agent in the Zoom Cobrowse SDK session can see the validation errors and give the customer guidance.